ShipHero MCP, the Claude marketplace plugin for ShipHero accounts, offers write access as an option. With it, a user working in Claude can create and update orders, manage holds and tags, adjust inventory, move stock and build kits. Write access also covers creating purchase orders, processing returns, recording shipments and adding 3PL charges.